`pause_turn` is the `stop_reason` value that a Claude API Messages response carries when the model paused and can be resumed. It belongs to agentic flows. The `stop_reason` field explains why generation stopped, and this value differs from `end_turn`, which means Claude finished its response naturally. A TypeScript agent can test for the pause directly:

```typescript
if (response.stop_reason === "pause_turn") {
  console.log("Paused - the turn can be resumed");
}
```